Collectors upload descriptions of antique firearms to an auction house's cataloging helper, built on `claude-opus-5-5`. Its HTTP wrapper treats any 200 as a finished answer and scans the text for "I can't" to spot declines. It misses some and mislabels others.

The Claude API has two kinds of decline that share status 200, so the status can't separate them:

| Kind | What comes back | Triggers fallback |
| --- | --- | --- |
| A safety classifier declines | 200 with `stop_reason: "refusal"` | Yes |
| Claude declines in its own words | 200 with ordinary text | No |

Fallback means sending the request to another model. To find the classifier's declines, test `stop_reason` and not `content`, `category`, or `explanation`:

```python
def is_refusal(response: dict) -> bool:
    return response["stop_reason"] == "refusal"
```

This Python check runs on the parsed JSON body. A reply that declines in prose returns `False` here, and no fallback follows it.